The **Verification Portal**, opened from the Claude Console's Grants or Programs page, isn't the route for internal use of Enterprise Frontier Safeguards (EFS) on Claude Platform on AWS or Claude Models on Google Cloud (Anthropic managed). If the aim is EFS for your own team's work in an internal organization, as opposed to offering it to customers, contact your Anthropic account team and leave the portal aside.